Injected requests are a threat that persists in Claude Enterprise MCP tunnels. A system located between Anthropic and your proxy can send requests of its own to the proxy. Anthropic restricts tunnel access, which blocks callers on the internet, but injection remains possible despite that restriction. The tunnel's TLS session also offers no proof that a given request came from Anthropic. For these reasons, each MCP server behind the tunnel must authenticate its callers itself.